`find_standards_progression_from_standard` is a Learning Commons Knowledge Graph tool that the `k12-lesson-differentiation` skill calls twice for a math lesson, using `caseIdentifierUUID`, the identifier of the resolved standard:

```
find_standards_progression_from_standard(caseIdentifierUUID, direction="backward")
find_standards_progression_from_standard(caseIdentifierUUID, direction="forward")
```

From the backward call Claude extracts the single primary prerequisite standard, which grounds the Below tier (the below-proficiency version of the lesson). From the forward call it extracts the single primary forward standard, which grounds the Above tier. Both are taken verbatim, and the skill says that omitting either is a critical failure.